Suppose your project is on GitLab or Bitbucket, or you uploaded the code, and recipients can't open the Claude Code session you shared. When the link requires repository access (recipients are admitted through their connected GitHub account), the origin of the code is a cause to check. Share instead from a session backed by a github.com repository that wasn't uploaded. This failure is the uploaded or non-GitHub code case.